# Troubleshooting: sign-in to the Microsoft 365 connector in Claude Desktop

These checks apply to the Microsoft Entra application registered for the Microsoft 365 connector in Claude for Government.

**Error `AADSTS65001`, or each member sees a consent prompt**

Admin consent has not been granted. Under **API permissions**, select **Grant admin consent for {your tenant name}** and confirm. This approves the permissions once for every member of the Microsoft tenant, so nobody is asked again at sign-in. Tenants that let members approve permissions themselves show the per-member prompt instead of the error.

**Error `AADSTS7000218` on managed devices**

**Allow public client flows** is off, which breaks brokered sign-in. Set it to **Yes** under **Authentication** and save, because Claude Desktop signs in as a public client and has no client secret. Be aware that **Yes** also permits the device-code flow, which can be abused for phishing.

**A policy such as Require compliant device is in use**

Such Conditional Access policies evaluate a device-identity claim that brokered sign-in carries. Brokered sign-in goes through the operating system's account broker on Windows and macOS devices that meet the brokered sign-in requirements. Confirm that both of its redirect URIs are registered: `ms-appx-web://Microsoft.AAD.BrokerPlugin/APPLICATION_CLIENT_ID` (with the real client ID) and `msauth.com.anthropic.claudefordesktop://auth`. The third URI, `http://localhost`, serves browser sign-in by returning Entra's response to a temporary listener on the member's machine. Keep all three, even when the need is unclear.

**A URI moved to an iOS/macOS section after saving**

This is expected for `msauth.com.anthropic.claudefordesktop://auth`, as both sections are public-client platforms. Open **Manage > Manifest** and verify that the three URIs sit under `publicClient.redirectUris`, not `web.redirectUris`. Delete `msauth.com.anthropic.claudefordesktop.helper://auth` if it is listed, since Claude Desktop does not use it.